**Why Anthropic's inbound ranges don't matter for API calls on Google Cloud**

An application built on Claude Models on Google Cloud (Anthropic managed) doesn't send its API requests to `160.79.104.0/23`, `153.61.224.0/22` or `2607:6bc0::/48`, the inbound ranges Anthropic lists for reaching the Claude API. The requests do end up at Anthropic, but an intermediary forwards them there. That intermediary is Google Cloud's gateway, and its hostname is `claude.googleapis.com`.